**Q: We set one header in `default_headers` and again in `extra_headers` with different capitalisation, and one of our values is bytes. Will that behave the same in v1 of the Anthropic Python SDK?**

Neither habit carries over from `0.x`. Version 1 matches header names case-insensitively, so the later entry replaces the earlier one instead of being sent alongside it. This includes headers that the SDK sets itself. If you need both values, join them yourself into one comma-joined value.

Header values must also be `str`. Passing `bytes` used to work despite the type annotations, but it now raises an error, so decode first:

```python
client.messages.create(..., extra_headers={"X-Signature": signature_bytes.decode()})
```